An internet-provider switch gave a dental-supply distributor new public addresses overnight, and the person who runs its Claude-powered order assistant is now blocked along with everyone else.

The beta IP allowlist can be repaired from an unlisted network by an admin or owner (owner or primary owner in Claude Enterprise), but only if **Allow admins to access this settings page from any IP address** (Claude Console) or **Allow owners to access this settings page from any IP address** (claude.ai) is selected. In that case:

1. Open the Claude Console or Claude in a browser and click **Open IP allowlist**, or go to the Security page (**Organization and access** in claude.ai).
2. Click **Add it** to add the current address, or turn off the allowlist.
3. Click **Save** and confirm.

Access can take up to 15 minutes to return.